**Replacing manual clicks in claude.ai settings**

A newsroom's tools developer spends each Monday making the same administrative changes by hand in Organization settings in claude.ai, where reporters use Claude under Claude Enterprise. She wants a scheduled program to do the work and needs a credential for it.

An Enterprise Admin API key is that credential. It manages a Claude Enterprise organization, the kind used for Claude apps such as claude.ai, through the APIs that its scopes cover. The scopes therefore decide which APIs her program can use with the key.

She begins by listing the jobs and the API behind each one. Managing members and groups uses the Admin API, and reading records for audits uses the Compliance API. Her key needs scopes that cover the APIs on her list. A Console Admin API key is a different credential, which manages a Claude Console organization.